Spreadsheet cleanup for a logistics analytics product runs in self-hosted sandboxes, on worker machines in a separate subnet from the web servers. When the security engineer drafts the networks allowed to reach the company's Claude Platform organization, she copies the web tier, the office, and the VPN, and stops there.

The draft is missing the workers. With IP allowlisting, in beta, Anthropic compares the public IP address of each covered request with the organization's list and denies the request if the address isn't allowed. An organization that uses self-hosted sandboxes has to list the sandbox workers alongside data centers, CI systems, offices, VPNs, and proxies.

She should add the workers' public addresses, both IPv4 and IPv6, and not their private subnet. The check that runs on saving looks only at her own current address, so it won't flag the omission.